`max_tokens: 0` returns a 400 error when a Claude Platform request uses extended thinking, the deprecated `"enabled"` thinking type with a fixed `budget_tokens` budget. The rejected field looks like this in a JSON request body:

```json
"max_tokens": 0
```

Cache pre-warming depends on that value, so pre-warming the prompt cache isn't possible with extended thinking.